A freelance mobile developer has a Flutter app whose live video feature misbehaves, and she has an hour before a client call. She wants a short list of things to rule out before she starts stepping through code.

The Video SDK Flutter 5-Minute Preflight Runbook is written for that moment. It belongs to the partner-built Zoom plugin, a Claude plugin for planning, building and debugging Zoom integrations, in the GitHub repository anthropics/knowledge-work-plugins. Its path is `partner-built/zoom-plugin/skills/video-sdk/flutter/RUNBOOK.md`, and its opening instruction is "Use this before deep debugging." It walks through the integration surface, credentials, lifecycle order, event handling, cleanup, quick probes and a decision tree.

The runbook describes itself as a recommended operational convention, not a required skill file. The entrypoint of the skill is `SKILL.md`, and the runbook serves as a checklist to run first.